An observability vendor ships a wrapper that logs its customers' Claude API calls. It validates options against a strict list and returns a simplified response. A customer complains that they cannot choose how stale reasoning is handled or see when it is discarded.

Claude's preserved thinking checks that history before a replayed `thinking` block is unchanged. Anything a library, proxy or gateway rewrites is an edit that its users cannot see or fix, so such middleware should give callers control in three ways:

- Forward the caller's `anthropic-beta` values unchanged.
- Forward `thinking.block_binding` unchanged.
- Return `input_transformations`, the response field that reports dropped blocks.

The strict list is the customer's obstacle, because an options schema that rejects unknown keys stops a caller from setting `prefix_mismatch_behavior` to `"drop_block"`.